**Code review question: what's allowed inside one `fallbacks` entry?**

*A colleague's PR stuffs extra request fields into each entry. Claude API, server-side fallback beta.*

Five fields are allowed: `model`, `max_tokens`, `output_config`, `speed` and `thinking`. Anything else can be set only on the request, and putting it in an entry returns a 400:

```text
fallbacks.{index}: '{field}' is not a supported field. Supported: model, max_tokens, output_config, speed, thinking.
```

Ask for those extra fields to be removed from the entries.

Check `thinking` as well. An entry's own `thinking` can't have the type `between_tools`, which also returns a 400 `invalid_request_error`. Either set `between_tools` on the request's top-level `thinking`, or give the entry a different type.